**Looking up cards, purchase cards and card requests through Claude**

Three card-related objects appear in the admin tool names of one Claude marketplace plugin: cards, purchase cards and purchase card requests. For cards, the tools are `expense___admin_searchCards` and `expense___admin_readCard`. Purchase cards have `expense___admin_searchPurchaseCards` and `expense___admin_readPurchaseCard`, while requests have `expense___admin_searchPurchaseCardRequests` and `expense___admin_readPurchaseCardRequest`. All six belong to the Navan plugin, which gives users access to their Navan financial and travel data in Claude.